# Briefing: The `IncreaseRequestApproveResponse` Object in the Claude API

`IncreaseRequestApproveResponse` is the approve response object in the Claude API's spend limit Increase Requests resource. It has eleven fields.

| Field | Type |
|---|---|
| `type` | `"spend_limit_increase_request"` (also the default) |
| `id` | string |
| `actor` | `SpendLimitIncreaseRequestActor` |
| `created_at` | string, date-time format |
| `period` | `SpendLimitPeriod` |
| `resolution` | `SpendLimitIncreaseRequestResolution` or `null` |
| `resolved_at` | string in date-time format, or `null` |
| `resolved_by` | `SpendLimitIncreaseRequestResolvedBy` or `null` |
| `spend_limit` | `SpendLimit` or `null` |
| `spend_summary` | `SpendSummary` or `null` |
| `status` | `SpendLimitIncreaseRequestStatus` |

**Nullable fields.** Five fields can be `null`: `resolution`, `resolved_at`, `resolved_by`, `spend_limit` and `spend_summary`. For `resolution`, which says how the request was resolved, the value is `null` while the request is pending.

**Period.** A `SpendLimitPeriod` is `"daily"`, `"weekly"` or `"monthly"`.

**Two spend fields.** The names `spend_limit` and `spend_summary` look alike, but the fields hold different things. A `SpendLimit` is a configured spend limit, that is, a cap on metered spend for one scope and period. A `SpendSummary` is a report row: the per-member effective-limit row associated with `GET /spend_limits/effective`. One describes a configured cap, and the other reports a member's effective limit.